Claude Models on Google Cloud (Google managed) supports the Cyber Verification Program with Enterprise Frontier Safeguards (EFS, in beta) on Google Cloud's Agent Platform after two steps, done with the setup guide from your Anthropic account team:

1. Set up your buckets.
2. Opt the project in to EFS.

Neither Google's enrollment steps nor the bucket setup performs the opt-in. The program must be on for the project as well. A data retention exemption that covers the program makes the opt-in unnecessary.